**Q:** I want my new function in anthropic-sdk-rust to accept a timeout and an on/off flag. Should those be extra parameters?

**A:** The CLAUDE.md of Anthropic's Rust SDK puts them elsewhere, under its rule "Leave room for the next option." A positional argument is something the call can't do without. A timeout, a limit or a switch is a setter on a builder or on the future. Your flag meets a second limit: a `bool` is allowed only as the one argument of a setter named after it. The rule also covers tuples, which are ruled out for values that may gain a part.